**Q: HTTP or WebSocket for a plugin's remote MCP server: what decides it?**

The interaction pattern decides it, going by the plugin-dev toolkit's reference on MCP (Model Context Protocol) server types for Claude Code plugins.

HTTP is recommended when you are integrating with REST APIs, need stateless interactions, use token-based auth, or have a simple request/response pattern.

WebSocket is recommended when you need real-time updates, are building collaborative features, treat low latency as critical, or require bi-directional streaming. In configuration, the first is declared with `"type": "http"` and the second with `"type": "ws"`.